**Round-0 diagnostic result: output-heavy, multi-turn, effort-sensitive**

The round-0 diagnostic profiles a Claude workload before an eval-driven cost search tests its grid of model tiers (rows, ordered by capability) and effort levels (columns). When it shows a workload that is output-heavy, multi-turn and effort-sensitive, expect the winner near the low-effort cells of the top rows. The winner is the cheapest cell that clears the quality floor. Budget the eval repeats for those cells.